After moving his search server to the newest MCP revision, Tomás noticed that stopped queries kept running. His code waited for a cancel message that never came, and he suspected the MCP Inspector was broken.

The Inspector is behaving correctly. His connection is modern, meaning it uses the 2026-07-28 revision, and it runs over Streamable HTTP. In that combination the Inspector does not send `notifications/cancelled`. It closes the SSE response stream that belongs to the request being cancelled, and that closure is the 2026-07-28 cancellation signal. His server therefore has to treat the closing of a request's own response stream as the instruction to stop that work.

The old notification still applies elsewhere. The Inspector sends `notifications/cancelled` on legacy connections (before 2026-07-28), and over stdio it uses the notification in either era.